Message threads, the stored conversations of the Claude Messages API, only ever grow by appending, which shapes how beta threshold compaction (`compact-2026-01-12`) works on them. When input tokens reach the trigger, the API returns a summary in a `compaction` block but stores neither that response nor the messages of the request behind it. A continue request from that response's `id` therefore returns a 404 error. The summary is used by creating a new thread from it.